Everyone at a translation agency should be able to ask Claude about the shared glossary repository, whichever Slack channel they are in. The developer knows to grant this once for the whole workspace but doesn't know where the workspace identifier comes from.

The glossary access is a Claude Tag Bundle, a named set of access for Claude. The workspace ID starts with `slws_` and comes from the List Slack Workspaces endpoint of the Claude Tag API. In the Python SDK, it is sent as `slack_workspace_id` in a target of type `slack_workspace`:

```python
import anthropic

client = anthropic.Anthropic()

target = client.beta.organization.claude_tag.bundles.targets.create(
    "capp_011CZkZjLP1cWxj5EtMmdgbq",
    target={
        "type": "slack_workspace",
        "slack_workspace_id": "slws_011CZkZnWa7xPc3uJfZe5LgT",
    },
)
```

The Bundle then reaches the workspace's channels, including public ones, which suits a glossary but not sensitive access. This beta API is available only to Claude Enterprise organizations.